Adobe Journey Optimizer is a plugin listed in the Claude marketplace on claude.com, under the tagline "Understand and troubleshoot your Journeys and Campaigns." It connects Claude to Adobe Journey Optimizer, abbreviated AJO. With it, a user can inspect, summarize and troubleshoot four kinds of AJO objects directly from Claude: journeys, campaigns, offers and channel configurations. The AJO MCP server behind the plugin is in beta.